A neuroscientist measuring gene expression in mouse tissue has two problems in one week. First the step that prepares the genome for read matching fails, and later the pipeline cannot work out which direction her library reads run.

Both appear under RNA-seq in the troubleshooting reference of the nextflow-development skill, which belongs to the bio-research plugin in Anthropic's knowledge-work-plugins repository. When the index for the STAR aligner fails in an nf-core RNA-seq run, the reference offers two fixes. She can increase memory:

```bash
--max_memory '64.GB'
```

or provide a pre-built index:

```bash
--star_index /path/to/star/
```

When strandedness detection fails, the reference says to specify the value explicitly:

```bash
--strandedness reverse
```

The common values it lists are `forward`, `reverse` and `unstranded`, and she picks the one that describes her library.